An events coordinator has finished a conference microsite and some layouts with Claude. The web team wants files, the printer wants a fixed document, a speaker works in Google Slides, and she has started taking screenshots for all three.

Screenshots aren't needed, because Claude Design exports its designs. The supported formats are HTML bundles, PPTX, PDF, and Google Slides. She can give the web team an HTML bundle, send the printer a PDF, and export to Google Slides for the speaker. PPTX is there for anyone working in PowerPoint. These exports are also how she can keep an archive copy of generated designs.

Two other routes exist. Claude Design supports hand-off to Claude Code, which suits the web team if they prefer to build from the design, and it can send designs to supported partner tools.